**Which call shows me one configured spend limit in Claude Enterprise, given its `spl_` ID? My key is read-only.**

A key with `read:spend_limits` is enough. The Spend Limits API, which serves Claude Enterprise organizations only and takes an Enterprise Admin API key, has `GET /v1/organizations/spend_limits/{spend_limit_id}` for this. It returns a single configured limit, so you can inspect the row that a `spend_limit_id` field pointed to. With the Python SDK:

```python
import anthropic

client = anthropic.Anthropic()

spend_limit = client.beta.organization.spend_limits.retrieve(
    "spl_01AbCdEfGhIjKlMnOpQrSt"
)
print(spend_limit.id, spend_limit.amount or "none")
```

Take care with a `null` amount on this row. It only says that no numeric limit is set. To tell unlimited from included-usage-only, read the member's effective row from `GET /v1/organizations/spend_limits/effective`.